A hackathon mentor is answering questions about a board-game companion app in which Claude calls a dice-rolling tool. The team set `strict: true` on that tool, and a student wonders whether the tool's schema is kept in the same way as a schema for Claude's final answer.

It is. Strict tool use, the Claude Platform name for `strict: true` on tools, runs through the same grammar pipeline as structured outputs, the feature that makes Claude's response follow a JSON schema sent with the request. Both therefore share one "qualified" Zero Data Retention (ZDR) rating. The JSON schema is the only thing cached, for up to 24 hours since it was last used. The app's prompts and Claude's outputs are not stored. The mentor adds the remaining condition: restrictions apply to Covered Models.